The lead of a six-person backend team notices that his strongest developers lose most of the week to writing docs, adding tests, reading each other's changes and cleaning up old code. He wonders where an AI tool should be pointed first.

Doctolib, the European healthcare platform, began with exactly those chores. According to Anthropic's case study, the company first brought in Claude Code to take repeatable work off its engineers. The work fell into four kinds: documentation, tests, pull request reviews and technical debt. These tasks kept pulling developers away from the problems that matter most on a healthcare platform. Jean-Claude Kuo, Staff Product Manager at Doctolib, described the situation this way: "Engineers were spending valuable time on repeatable tasks instead of solving complex healthcare challenges." The case study reports that this first rollout worked.